**Q: How do I get the effective settings for a single Claude Tag Slack workspace, with our org defaults applied?**

Call the Claude API's beta Get Slack Workspace endpoint with `include_inherited=true`:

```
GET /v1/organizations/claude_tag/slack_workspaces/{id}?include_inherited=true
```

With that parameter, `settings` holds what applies in the workspace once the organization's Slack defaults are taken into account. Without it, `settings` shows only what the workspace itself stores. Be ready for one failure case: if a settings level could not be read, the request with `include_inherited=true` fails with 503 rather than resolve against that level.